A legal operations analyst scheduled the team's first renewal sweep, found the report file afterward, and saw nothing arrive in Slack. She assumes the agent lacks permission to post.

With Renewal Watcher, the managed-agent template in anthropics/claude-for-legal, the agent never sends Slack messages itself. The `alert-writer` worker emits a `handoff_request`, a message asking for delivery, and the orchestrator routes it to a Slack send worker. The channel comes from the deploying team's playbook configuration, specifically the **House style → Renewal alerts** field. The README says to set that field before the first scheduled run or the handoff will dead-letter, meaning it goes undelivered. The first thing for her to check is therefore whether **House style → Renewal alerts** names a channel in the playbook configuration, and to fill it in before the next scheduled run.